After bringing up a trial agent server on his laptop, a developer prototyping an inventory bot for a bike shop has one question: which address and key does his code use?

For the quickstart stack of self-hosted Claude Managed Agents, the server answers at `http://127.0.0.1:8400`, and its key is the `CMA_SERVER__API_KEY` line in the `.env` file. From the directory that contains `.env`, he runs:

```bash
export ANTHROPIC_BASE_URL=http://127.0.0.1:8400
export ANTHROPIC_API_KEY=$(grep '^CMA_SERVER__API_KEY=' .env | cut -d= -f2)
```

The directory matters because `grep` opens `.env` by a relative path. The official SDK and the `ant` CLI read these two variables, so both now reach his server.

If he later deploys on Kubernetes, he sets `ANTHROPIC_BASE_URL` and `ANTHROPIC_API_KEY` for that deployment and leaves the port-forward running while he makes calls.